A client cannot see a dynamic workflow itself, or the agent's calls that start and manage its runs, so tracking a run in a Claude Managed Agents (beta) multiagent session means reading events. One event announces the run (`workflow_run.created`). Three report its state (`workflow_run.status_running`, `workflow_run.status_idle`, `workflow_run.status_ended`). One reports errors and refused starts (`workflow_run.error`), and two mark phase boundaries (`workflow_run.phase_started`, `workflow_run.phase_ended`). The field common to every one of the seven is `workflow_run_id`.